Nothing is stored yet when you click **Save changes** after editing a live Linked billing app's redirect URIs (**Settings** tab) or its name or homepage (**Appearance** tab) in the Claude Console. In the Claude Platform OAuth beta, a dialog box comes first, and it may list domains under **Prove your domain**. Prove them one at a time by adding each DNS TXT record, clicking **Check**, and moving on with **Next domain** or **Continue** once it reads **Proven**. The edit is saved and submitted for review when you click **Save and send**.